Ravi's employer routes Claude through a Claude apps gateway, and he used to message an administrator whenever he forgot his spend limit. He also keeps several projects on one laptop, and a Remote Control session he wanted had run in a different folder from the one open in his editor. He hunted for that folder by hand.

Claude Code in VS Code covers both needs as of version 2.1.359, dated January 5, 2027. That release added the spend limit of a Claude apps gateway to Account & usage, so Ravi can read the figure there. It also added an "Open folder" button for a Remote Control session that ran in another folder on the same computer. He clicks the button instead of searching. The button is for folders on the same computer as VS Code.